# Decision Guide: Do Inference Hooks Fit Your Organization?

Inference hooks give a compliance team a way to review and enforce policy on content before it gets to Claude: each prompt, each tool call response, and uploaded file text. The organization hosts a server that gives an allow or deny answer. Use the questions below to judge whether the feature matches your need.

**Which plan are you on?**
Inference hooks are generally available to Enterprise plans.

**What is the goal?**
Three uses are common:

| Goal | Why inference hooks suit it |
|---|---|
| Data loss prevention | Your server sees a prompt before Claude responds and can deny it. |
| Real-time transcript archival | Claude sends prompts to your server as they are submitted. |
| Enforcing your own organization's policies | Your server applies the policy you define. |

**Do people use more than one Claude product?**
Coverage extends to Claude, Claude Code, Cowork, and every other Claude Enterprise product. A single setup serves the entire organization, and it includes tool calls made through skills, plugins, and connected tools. A company where some staff chat in Claude, developers work in Claude Code, and others use Cowork configures inference hooks once rather than per product.

**Can you host a server?**
The policy check runs on a server you operate. If that server is unreachable, returns an error, or answers late, the request proceeds unchecked by default, unless the "Failure handling" setting has been changed to block it.